Setting **Scope** to a workspace where you hold Workspace Admin, Workspace Developer, or Workspace Limited Developer is how someone with the organization user role gets a Claude API key. The **Scope** setting is reached by clicking **Create key** on the Claude Console's API keys page. Should alternative connection methods show up first, **Somewhere else** moves you past them.